Before ordering stock, a bakery chain's purchasing agent pauses until a manager approves the order, and approvals sometimes sit for hours. The developer wrote a script that shuts the session down during these waits to avoid paying for dead time.

On Claude Managed Agents the wait is usually unbilled already. Runtime accrues only in `running` status. A session that is `idle`, meaning it awaits your next message or a tool confirmation, adds no runtime charge, and neither does one that is `rescheduling` or `terminated`.

Async tools are the exception to check. With async tools, a session stays `running` while other work continues, even though one tool call is waiting for your answer. If the purchasing agent keeps comparing supplier prices while the approval is pending, that period counts toward runtime at $0.08 USD per session-hour.